Code Review, Claude's pull request review feature for Team and Enterprise plans, supports repositories hosted on GitHub. That includes GitHub Enterprise Server and GitHub Enterprise Cloud with data residency. The data residency case has its own setup path: an Owner of the Claude organization follows the GitHub Enterprise Server admin setup and enters the enterprise's `ghe.com` hostname.